Before writing a pipeline that sends Claude a task on the company's own test machines, Gustavo audits versions. He had updated the machines that execute sessions but forgot the CI host that issues the commands, which still carries an older install.

That host matters as well. For Claude Code self-hosted environments (public beta, Team and Enterprise plans), the `--environment` and `--ref` dispatch flags require Claude Code v2.1.224 or later on the machine that runs the test script. `--environment` picks the environment where the session is created, and `--ref` bases the checkout on a named ref:

```bash
claude -p "<prompt>" --environment <environment-id> --ref <branch> --output-format json
```

The self-hosted runner has the same floor of v2.1.224, so Gustavo can hold both the runner and the scripting machine to one minimum version.